**Q: I averaged the idle time between my Claude API calls to pick a prompt cache TTL. Is that the right measurement?**

Two things need changing. First, measure gaps from the start of one request to the start of the next. The time the model spends generating counts against the TTL (how long a cache entry lives), so idle time measured from the end of a response understates the gap.

Second, look at the distribution of those start-to-start gaps instead of their average. The 1-hour duration writes at 2x base input price against the default's 1.25x, pays only through prevented misses, and costs more than the default on gaps beyond an hour. An average hides how many gaps fall in the range where it helps.